A school's quiz generator sat untouched for a long time. It names a model that the Claude API has since retired, and it sets a low randomness value. The volunteer upgrading it to the `anthropic` Python SDK 1.x is debating whether to delete `temperature` or preserve it through `extra_body`, the dict merged into the request JSON.

That question comes second. A call pinned to a model its platform has retired needs a replacement model first, and the replacement determines whether `temperature`, `top_p` or `top_k` can stay.

On API version `2023-06-01`, Sonnet 4.6 accepts the setting, so `extra_body={"temperature": 0.2}` is an option if the generator depends on it. Claude Sonnet 5.6 rejects non-default values. Opus 4.7 and later Opus models return a 400 for any request carrying one of the three. Choosing Sonnet 5.6 or one of those Opus models means the custom value is deleted.